An employee handbook edit can leave a state supplement obsolete, wrong or incomplete, and it can also call for a new supplement in a state that previously needed none. Anthropic's employment-legal plugin has Claude test for both outcomes, along with whether the supplement modifies the text being changed, for every state supplement listed in the plugin's CLAUDE.md configuration file. The three questions make up the state supplement impact step of the `handbook-updates` skill.